No single figure gives the cost of reading a cached prompt prefix on the Claude API. The standard rate is 0.1x the base input price, with two groups of exceptions. The rate is 0.05x on Claude Sonnet 5.5, Sonnet 5.6, Opus 5.5 and Opus 5.6, and 0.025x on Claude Fable 5.1, Fable 5.2, Mythos 5.1 and Mythos 5.2. Prompt caching pricing lists this charge as cache hits and refreshes.